**Q: I'm parsing Enterprise Frontier Safeguards data on a Claude API user profile. What features can show up, and can I treat an absent key as "off"?**

Don't treat it as off. The `programs.efs.features` map has a key for every feature that the caller's organization may read, approved or not, and a missing key does not mean that the feature is inactive. The keys are:

- `data_retention_exemption`: use of models that normally require data retention, without the data being retained.
- `cmek`: customer-managed encryption keys.
- `storage`: customer-owned storage.

Anthropic may add features, so ignore keys you do not recognize. Read the map from a retrieved profile, since lists show `efs` as `null` for every profile, and send no user-profiles beta header, since `user-profiles-2026-09-04` and earlier headers omit `programs`.